**Covering the cost of a linked customer's request**

You might want to absorb the cost of some Claude API calls for a customer who normally pays through linked billing (beta). Switching the payer isn't enough when the call still authenticates with that customer's access token, because such a request can't be billed to you. It fails with an uncoded `400 invalid_request_error`. Change the credential to your operator service account for requests you fund. The setting that triggers the rejection on a customer's token is `bill_to: "self"`.